Emeka is designing a cache for an agent host and has two descriptions of the same skill from a Model Context Protocol (MCP) server: a stored file list and a fresh folder listing. He hunts for a version stamp to match them and considers merging the two.

SEP-2640, the MCP Skills Extension (Final, created 2026-04-23), offers no such stamp. It defines no shared version or cache token that shows whether a `resources/directory/read` result and a skill entry describe the same server snapshot.

It assigns roles instead. The manifest, the entry's `resources` list, is authoritative for what the host may read under its current approval. A directory read is a live observation that may run ahead of or behind it. Hosts MUST NOT treat the directory result as extending the manifest, so Emeka keeps the two separate and refreshes the entry with `skills/get` when they disagree.